The person responsible for a subscription site's sign-in system keeps hearing about failed logins from customers before anyone on the team notices. She wants something watching that part of the system around the clock, and she wants to say what to watch for in ordinary words.

With the Firetiger plugin in Claude Code, she runs:

```
/firetiger:create-agent
```

This command creates an autonomous monitoring agent from a plain English goal. For her case, the goal can be "watch for authentication failures." A teammate who looks after the API could give a goal like "monitor API routes for errors and slow responses." The agents it creates provide always-on monitoring, and the command can be pointed at any part of a system, so the login flow and the API can each get their own.